**Hi! My Messages calls work again now that I tell Claude to drop mismatched thinking blocks, but my pre-flight token count still blows up with the same 400. Is there an equivalent knob for counting?**

There is, and it's the one you already use. Token counting on the Claude API accepts `prefix_mismatch_behavior`, which controls how a thinking block is handled when the content before it has changed. It needs the same beta header as your Messages requests, `anthropic-beta: thinking-binding-controls-2026-08-01`. Add this to the counting request:

```json
{
  "thinking": {
    "type": "adaptive",
    "block_binding": {
      "prefix_mismatch_behavior": "drop_block"
    }
  }
}
```

The API doesn't store the setting between requests, so sending it on Messages calls does nothing for your counting calls. Include both the header and the setting each time.